Writes from a running Claude Managed Agents session can stop arriving in a memory store even though the session itself keeps going. That pattern is what happens when the store has been archived: existing sessions continue, their writes do not land, and new sessions are unable to reference the store at all. The state cannot be undone, as Managed Agents has no way to unarchive. Calling `.archive()` on a production memory store is something to do only when the user has explicitly asked.